Pulling messages through a Slack connection takes seconds, while navigating Slack on screen takes much longer and is more error-prone. That gap explains why people who want faster results in Claude Cowork or Claude Code should set up connectors, the direct integrations with their most-used tools, wherever one exists. The slower route, in which Claude operates desktop apps by clicking and typing, is called computer use. It is a beta feature of the Claude Desktop app for Pro, Max, and Ultra plans.